Before relying on a fresh database backup of self-hosted Claude Managed Agents, for instance ahead of an upgrade you might roll back, you can check it with no downtime. The pass condition is simple: the backup loads with no error. Nothing runs against the loaded copy, so no server is started on it, and the copy is deleted once the load is done. That throwaway copy is a second database named `<database>_restored`.